`overloaded_error` (HTTP 529) on the Claude API calls first for retries with exponential backoff, and three further measures are worth considering. One is switching to a different model; Haiku is often less loaded, though that is a tendency and not a guarantee. Another is spreading requests over time instead of sending them in a burst. The third is implementing request queuing in the application.